Creating a session and running model inference inside it are metered differently in Claude Managed Agents (beta). The create call is one request to a Managed Agents endpoint, so it counts toward the organization's RPM (requests per minute) limit, which is tracked apart from Messages API token limits. The inference that follows draws tokens from the organization's ordinary allowance, the standard ITPM/OTPM limits on input and output tokens per minute.